`networking` should appear explicitly in every API request that creates a Claude Managed Agents (beta) cloud environment. Left out, it resolves to `unrestricted`, which is full outbound access apart from a general safety blocklist. The Claude Console begins differently: its environment creation form opens with **Limited** selected and nothing else allowed. A Python `config` that states the mode outright:

```python
config={
    "type": "cloud",
    "networking": {"type": "limited"},
}
```